`@claude review always` is a comment command in Claude Code Review that subscribes a single pull request to a review on each push.

```
@claude review always
```

It fits, for example, a repository whose **Review runs** setting is Manual, where reviews otherwise run only on request. The subscription is available only for a pull request that isn't a draft and doesn't come from a fork.